**Can't find a symbol in the Flutter reference behind the Zoom plugin's Video SDK skill. What now?**

Run a targeted recrawl of the missing pages. That is the step suggested by the troubleshooting notes for the Video SDK Flutter skill in the Zoom plugin, a partner-built Claude plugin in Anthropic's knowledge-work-plugins repository. The skill's Flutter reference was discovered from docs links and crawled from `sdk/custom/flutter/index.html`. According to the notes, that crawl completed with one page-level error among a very large set of pages, so the collected reference may have a gap. If a specific symbol does not turn up, fetch the missing pages again and check there.